**Q: We're on the Claude Team plan. I assumed only Premium seats get Claude Code, so do I have to upgrade all my developers?**

You don't. Every seat on the Team plan includes Claude Code, Anthropic's command line coding tool, so a developer without a Premium seat can still install it and sign in with the Team account. What a Premium seat adds on the Team plan is more usage, which is meant for team members with heavier workloads. A sensible approach is to give Premium seats to the people whose workload calls for the additional usage and leave the rest on their current seats. Note that this applies to the Team plan; older Enterprise plans do restrict Claude Code to particular seat types.